# Decision Guide: Which NPI Registry Tool Fits the Question?

Claude's NPI Registry connector works with the National Provider Identifier (NPI) of US healthcare providers, using the CMS NPPES registry. It has three core tools, `npi_validate`, `npi_lookup` and `npi_search`, and the right one depends on what you already hold and what you want back.

**You have a number and want to know whether it is well formed.** `npi_validate` fits. It checks the NPI's format and its Luhn check digit locally and instantly, and it makes no API call.

**You have a number and want the provider behind it.** `npi_lookup` fits. It retrieves the complete record, including credentials (MD, DO, RN, PA-C, etc.), primary specialty/taxonomy codes, state license numbers, practice addresses, phone numbers and enumeration status. The provider reported those license numbers, so they do not show that a license is active; the state licensing board can confirm that.

**You have no number, only a description.** `npi_search` fits. A query can combine first and last name, organization name, location (city, state or ZIP) and specialty/taxonomy descriptions. Wildcards and name alias expansion are supported.

Search is also the route for finding providers by specialty and place, whether you are building a network, identifying referral partners or analyzing provider availability. Prompts of this kind include:

- "Search for nurse practitioners in ZIP code 90210"
- "Show me orthopedic surgeons in California with their practice addresses"
- "Find all cardiologists practicing in Boston, Massachusetts"